`external_key_id` is a string attribute on each Workspace listed by the `anthropic_beta_workspaces` data source in the Anthropic Terraform provider. It is the ID of the customer-managed encryption key (CMEK) configuration that the Workspace uses. When the field is set, data stored for the Workspace is encrypted with the referenced key. Setting it requires CMEK to be enabled for the organization. The key configurations themselves are created with the External Keys API.